`OPERATOR STEERING:` is the prefix on messages that a human sends to the agent in the example Claude Code config of Anthropic's repository anthropics/cwc-long-running-agents. Such messages arrive through the steer hook, `.claude/hooks/steer.sh`, which surfaces the content of `./STEER.md` to the agent once and then clears it. The project's CLAUDE.md, under the heading "If you're told to stop", tells Claude to treat these messages as higher priority than its current plan.